**Automatic context compaction (Anthropic Python SDK)**

Automatic context compaction is a feature of the Anthropic Python SDK that compresses an agent's conversation history once token usage passes a threshold that the developer can configure. With the history compressed, a long-running agentic task can continue beyond the typical 200k token context limit. The Claude Cookbook recipe "Automatic context compaction", published November 24, 2025, demonstrates it with Anthropic SDK 0.74.1 or later and the model `claude-sonnet-4-6`. For Opus 4.6, that recipe recommends server-side compaction instead of this SDK-based form.